**Welcome Note to a New Teammate on Our Claude Managed Agents Dashboard**

Hi Tomás,

You'll be maintaining the dashboard that our writers use to drive Claude Managed Agents sessions. Each control on it ends in the same request, `POST /v1/sessions/{id}/events`, and only the event type varies. Here is the wiring.

The **chat box** sends `user.message` with whatever the writer typed.

The red **Stop** button sends `user.interrupt`, which interrupts the agent while it is running. Keep it separate from the chat box, because the two are different event types.

**Polish against rubric** sends `user.define_outcome`. That event begins a loop in which the session iterates on its work and is graded against a rubric.

The **Approve** and **Deny** buttons both send `user.tool_confirmation`. They appear when a tool call has paused for approval. You'll see them for calls under `always_ask`, and sometimes under `auto`, whenever the server reached no determination on a call.

Two events have no button. Our backend sends `user.custom_tool_result` after it runs one of our custom tools, such as the style-guide lookup, to give the agent the result. Don't confuse it with a confirmation: one supplies output, and the other grants or refuses approval. The backend also sends `system.message` to append system-level context when an editor changes the house rules mid-session, which works only on supported primary models (Claude Sonnet 5 isn't one).

That makes six event types on one endpoint. Start by tracing the Stop button through the code.

Mira